Contributors who want a model for tagging a Model Context Protocol (MCP) conformance scenario with a SEP number have four examples that predate the formal rule. SEP-1613 is covered by `JsonSchema2020_12Scenario` and SEP-1034 by `ElicitationDefaultsScenario`. For SEP-1699 the scenario is `ServerSSEPollingScenario`, and for SEP-1330 it is `ElicitationEnumsScenario`. These TypeScript scenarios already existed in the conformance repository when SEP-2484, created on 2026-03-27, named them in its reference implementation as demonstrations of the pattern it made official.